**Anthropic's crawler IP address list**

Anthropic's list of crawler IP addresses helps a site owner identify where a crawler comes from. If a crawler has a source IP address on the list, that indicates the crawler is coming from Anthropic, whose web robots are ClaudeBot, Claude-User and Claude-SearchBot. Blocking those addresses may not work correctly as an opt-out from crawling, which requires modifying the site's robots.txt file instead.